Seats, invites, active users and adoption for an organization appear together in one record per day. Seats and invites are in `assigned_seat_count` and `pending_invite_count`. Active users are in `daily_active_user_count`, `weekly_active_user_count` and `monthly_active_user_count`, and adoption is in `daily_adoption_rate`, `weekly_adoption_rate` and `monthly_adoption_rate`, alongside `starting_at` and `ending_at`. Group-scoped requests leave the seat, invite and adoption values null. These records come from the Claude API's beta Get Activity Summaries endpoint, `GET /v1/organizations/analytics/summaries` (Claude Enterprise plan, `read:analytics` scope).